**Before I write any code: what's the overall shape of a Claude batch job in Go? Which calls, in which order?**

Three calls on `client.Messages.Batches` cover the Message Batches API workflow in the Go SDK.

1. **Submit.** `client.Messages.Batches.New(ctx, anthropic.MessageBatchNewParams{...})` sends the requests and returns the batch, including `batch.ID`.
2. **Poll.** Call `client.Messages.Batches.Get(ctx, batch.ID, anthropic.MessageBatchGetParams{})` repeatedly until `batch.ProcessingStatus` equals `anthropic.MessageBatchProcessingStatusEnded`.
3. **Read.** `client.Messages.Batches.ResultsStreaming(ctx, batch.ID, anthropic.MessageBatchResultsParams{})` gives you a stream of per-request results.

The polling step exists because batches run asynchronously: `New` returns a batch object, and the responses come later. Most batches complete within 1 hour, with a maximum of 24 hours. In the last step, results arrive in any order, so match each one to its request by `CustomID`.